# The shared fields of hook inputs in the Python Agent SDK

A hook in the Python Agent SDK (`claude-agent-sdk`) is a callback that runs at a particular event, such as just before a tool executes. The callback receives a dictionary that describes the event, and all of these dictionaries share one foundation, a `TypedDict` named `BaseHookInput`.

```python
class BaseHookInput(TypedDict):
    session_id: str
    transcript_path: str
    cwd: str
    permission_mode: NotRequired[str]
    prompt_id: NotRequired[str]
    effort: NotRequired[HookEffort]
```

Three strings are guaranteed. `session_id` identifies the current session, `transcript_path` points to the session's transcript file, and `cwd` holds the current working directory.

The other three keys are marked `NotRequired`, so a given input may lack them. `permission_mode` is a string naming the permission mode in effect. `prompt_id` is a string holding the UUID of the user prompt that is being processed. `effort` is not a plain string: its type is `HookEffort`, and it reports the effort level at the time the hook runs, in a value like `{"level": "high"}`.

Event-specific types build on this base by subclassing it. Each adds a `hook_event_name` key whose `Literal` type allows exactly one value:

| Input type | `hook_event_name` |
| :- | :- |
| `PreToolUseHookInput` | `"PreToolUse"` |
| `PostToolUseHookInput` | `"PostToolUse"` |
| `PostToolUseFailureHookInput` | `"PostToolUseFailure"` |
| `UserPromptSubmitHookInput` | `"UserPromptSubmit"` |
| `StopHookInput` | `"Stop"` |

Because the name is fixed for each type, a callback that serves several events can read `hook_event_name` to learn which additional keys to expect, while reading `session_id`, `transcript_path` and `cwd` without any check.